**Q: We're starting on Claude agents and my teammate says the `ant` CLI can only do a subset of what the Anthropic SDK does. How should we decide which to use?**

Your teammate is mistaken about capability. The Anthropic CLI (`ant`) and the SDK hit the same Claude API, so the choice concerns where a call lives, not what is possible. The rule is "CLI for the control plane, SDK for the data plane." The control plane means relatively static resources that you define, configure and debug, such as agents and environments; those calls live in your repo, CI and terminal. The data plane means dynamic resources, namely sessions and events; those calls live in application code and run on every task or turn.